**`type: vault`**

`type: vault` is the top-level line that tells the Anthropic CLI's `ant apply` to treat a file as a Managed Agents vault, the container that holds credentials. It is required whenever the file lives outside the `vaults/` directory, because `ant apply` never infers a vault from a filename. A file placed directly in `vaults/` is recognized by its location.

```yaml
# agents/summarizer/vault.yaml
type: vault
display_name: Team vault
```